# Design note: keep the capture hook out of production runner images

**Context.** In a Claude Code self-hosted environment, cloud sessions execute on a runner image that the organization itself builds and maintains. The feature is a public beta for Team and Enterprise plans. End-to-end tests of such an image use a capture hook: a Stop hook, fired when Claude finishes a turn, that writes the final reply to a file in the directory named by `E2E_REPLY_DIR`.

**How the hook reaches sessions.** It consists of two pieces in the runner host's `~/.claude/`. One is an executable script at `~/.claude/hooks/e2e-stop-hook-capture.sh`. The other is a settings block merged into `~/.claude/settings.json`, which registers the script as a `command` hook on `Stop` with a `timeout` of 10:

```json
{"hooks":{"Stop":[{"hooks":[{"type":"command","timeout":10,"command":"\"$CLAUDE_CONFIG_DIR/hooks/e2e-stop-hook-capture.sh\""}]}]}}
```

The runner seeds `~/.claude/` into every session, so the hook applies to all sessions on that runner and not just to the ones a test script creates.

**Decision.** Install both pieces only on runners that serve the test environment, and leave them out of the image used for production.

**Reasoning.** The hook is inactive when `E2E_REPLY_DIR` is unset or points to a missing directory, which can make one shared image look acceptable. That safeguard depends on the variable staying unset. If it were set by accident on a production runner and the directory existed, every session's final reply would be written to disk. The same behavior does no harm on a throwaway CI runner, where capturing replies is the purpose.

**Consequence.** The two files are added on the test runner's host before the runner starts, because the runner snapshots `~/.claude/` only once, at startup.